**Which numbers does the PTC tutorial track, and where does its call count come from?**

*I've built tool-using agents before and want to benchmark mine the same way.*

The Claude Cookbook's tutorial on Programmatic Tool Calling (PTC, where Claude's code calls tools in the code execution environment), dated November 24, 2025, reports three metrics per agent run: API calls to Claude, total tokens used and total elapsed time. For the PTC run's printed metrics, its Python code gets the call count by counting assistant messages in the conversation history, `conversation_ptc`:

```python
print(
    f" Total API calls to Claude: {len([m for m in conversation_ptc if m['role'] == 'assistant'])}"
)
print(f" Total tokens used: {total_tokens_ptc:,}")
print(f" Total time taken: {elapsed_time_ptc:.2f}s")
```

With `claude-sonnet-4-6`, that expression gave 3, printed alongside 15,919 tokens and 34.88s.